Passing a native Zoom SDK callback over to managed code is done, in the Zoom plugin's "SDK Wrappers and GUI Integration" guide (Anthropic's knowledge-work-plugins repository), by an unmanaged method that calls into the managed `ZoomSDKManager` wrapper. When a session is joined, `onSessionJoin()` runs this line:

```cpp
ZoomSDKManager::Instance->OnSessionStatusChanged("Joined", "Session joined successfully");
```

The method belongs to a singleton whose one instance comes from the static `GetInst()` function, and the class is called `NativeEventHandler`.